**Check first, then write**

A shopper asked for a jacket and mentioned size medium, vegan leather only, a budget usually under $200, and a love of earth tones. The agent in this April 24, 2026 Claude Cookbook example, configured with `claude-sonnet-4-6` by default, looked for existing notes through its bash tool and came up empty. Its write tool then recorded those four preferences for future visits. The place it checked and filled was a Claude Managed Agents memory store, a persistent set of text files attached to the session. The feature is in public beta.